**Channel memory and what removal does to it**

Memory, in Claude Tag, is what Claude keeps about a Slack channel between sessions. Removing the channel deletes it for good. Related data can stay behind, including workspace notes that Claude saved from the channel and files on the organization's self-hosted runners. For a channel shared across an Enterprise Grid, the memory itself can remain. Channel removal is part of the Claude Tag API, a beta open only to Claude Enterprise organizations.